**Long answers, odd output counts**

A technical writer named Hana uses a Claude Agent SDK script to draft release summaries. She logs token counts from each assistant message and already skips repeated message IDs, yet the output numbers don't match the pages of text she receives.

Her deduplication is fine. Per-step usage on assistant messages, once duplicate IDs are removed, is accurate for input tokens and cache tokens. The per-step `output_tokens` value is only a placeholder: Claude Code builds each assistant message from the usage the API reported when the response began, before the response was generated.

The real output count arrives at the end of the response, and Claude Code adds it to the result message. Hana should keep her per-step input and cache figures and take output from results. In TypeScript she adds up `message.usage.output_tokens` across the call's results, which covers the main agent loop. For figures that include subagents, she reads `modelUsage` (`model_usage` in Python).